**Q: How do I start the account-intelligence exercise in the Agent SDK workshop? And which account does it look at first?**

In Anthropic's Agent SDK workshop (anthropics/agent-sdk-workshop), launch the account-intelligence breakout with this command:

```
./workshop breakout account-intelligence
```

The default task is account A-2201, a customer called Pelledryn Data Sciences. That account is the breakout's edge case: its usage numbers look healthy, but its executive sponsor is departing. When you run the default task with the breakout's starting system prompt, the agent should flag that sponsor risk and not report a healthy account.